# How an `anthropic_beta_deployment` names its agent and opens a session

The Anthropic Terraform provider, which is in public beta, manages Claude Managed Agents resources as code. Its `anthropic_beta_deployment` resource describes a deployment: a configured instance of an agent, bound to an environment, credentials, initial events and an optional schedule. Two of its required arguments decide which agent runs and what that agent hears first.

The first is `agent`. Its shape is doubled: the outer `agent` argument contains a required inner object, also called `agent`, and that inner object carries the agent's `id` (a String) and `version` (a Number). The full paths are therefore `agent.agent.id` and `agent.agent.version`.

```terraform
agent = { agent = { id = "agent_011CZkYpogX7uDKUyvBTophP" } }
```

This line sets no `version`. In that case the deployment pins whichever version is latest at the moment it is created, and pins the latest again whenever `id` changes. Deleting a `version` that was set earlier leaves the deployment on its current version.

The second is `initial_events`, the list of events sent to each session immediately after creation. Three optional event attributes are available in it: `system_message`, `user_define_outcome` and `user_message`. A `user_message` holds a `content` list of blocks, and the block attributes on offer are `document`, `image` and `text`, all optional.

```terraform
initial_events = [
  {
    user_message = {
      content = [
        {
          text = { text = "Compile yesterday's orders into report.md." }
        },
      ]
    }
  },
]
```

The text block repeats the doubling seen in `agent`: a `text` object wraps a `text` string.